`client.messages().createStreaming(params)` is the streaming call in the Claude Java SDK. It accepts a `MessageCreateParams` object and returns a `StreamResponse<RawMessageStreamEvent>`, the handle for the events of the response. The documented usage opens that handle in a try-with-resources block and reads the events inside the block by calling `streamResponse.stream()`.

```java
try (StreamResponse<RawMessageStreamEvent> streamResponse = client.messages().createStreaming(params)) {
    streamResponse.stream()
        .flatMap(event -> event.contentBlockDelta().stream())
        .flatMap(deltaEvent -> deltaEvent.delta().text().stream())
        .forEach(textDelta -> System.out.print(textDelta.text()));
}
```